A new campaign has just been set up in XO Medtech, and the marketing coordinator responsible for it doesn't know where to begin or whom to email first. The XO Medtech plugin for Claude includes a skill for this stage, `plan-outreach-sequence`. It picks a segment of companies and contacts within an XO Medtech campaign and then drafts their first outreach emails for review. The marketplace listing says to use it when someone wants to start outreach on a campaign or plan who to contact next. The coordinator asks Claude to start outreach on the campaign and then reads over the drafted first emails for the chosen segment.